**Giving one workspace its own limit, then removing it**

Marguerite runs operations for a research lab that uses the Claude API. A student group's workspace needs a different traffic ceiling during a two-week experiment, and afterward she wants that special setting gone.

Both steps use the Set Workspace Rate Limits endpoint:

```
POST /v1/organizations/workspaces/{workspace_id}/rate_limits/{rate_limit_id}
```

This endpoint sets or clears rate-limit overrides for one rate-limit group in a workspace. The path holds two identifiers, `{workspace_id}` and `{rate_limit_id}`. Marguerite sends a `POST` to set the override when the experiment begins, and another `POST` to the same path to clear it at the end. A call covers one rate-limit group, so overriding two groups takes two calls. To view the workspace's limits, she uses `GET /v1/organizations/workspaces/{workspace_id}/rate_limits`.